**Marking a job complete after pressing stop**

Consider an application with a stop button that interrupts a Claude Managed Agents (beta) session while the agent has a dynamic workflow run under way. Activity dies down, and the application is tempted to label the job complete. That label would be wrong if the interrupt paused the run, since the run has not ended and the session's work remains unfinished. The run belongs in the client's set of open runs, in the paused state, until its `workflow_run.status_ended` event appears.